The end-to-end evaluation in the Claude Cookbook guide "Retrieval augmented generation" (July 2, 2024) covers 100 questions and prints running accuracy along the way. Its recorded Level 3 run, which combines summary indexing with re-ranking, used Claude 3 Haiku for generation and Claude 3.5 Sonnet for judging. After 90 questions it printed:

```text
Processed 90/100 questions. Current Accuracy: 0.8000
```

Around that point each question took roughly 5 to 6 seconds. Absolute values will differ when the evaluation is run again on current models.